**Q: For a specialized health product like Juno, I assume they run a fine-tuned model rather than relying on prompts. Right?**

Not anymore. Juno, an AI health assistant for people with chronic illness, did rely on a fine-tuned model early on. The team then found that prompting Claude, and moving to each newer release, beat what fine-tuning gave them. They shifted to a system prompt, the standing set of instructions the model works under, and refined it over three to four months to roughly 4,000 lines so that it would perform consistently well for their users. That comparison reflects Juno's own experience as reported in Anthropic's case study.